The Claude Code session picker, opened with `claude --resume`, handles a selected session according to where it came from. A session from another worktree of the same repository resumes in place, or in your current directory when its own worktree no longer exists. For a session from an unrelated project, Claude Code copies a `cd` and resume command to your clipboard instead. If that project's directory no longer exists, the session resumes in your current directory.